# What a compaction trigger counts, and which prompt gets billed

Compaction at a token threshold is a Messages API feature that has the model summarize a conversation once the prompt reaches a set size, called the trigger. As tested on Claude Haiku 5.5, the trigger defaults to 150,000 tokens and cannot be set below 50,000. Anthropic's October 21, 2026 measurement on that model, run on the Claude API with no tools, adaptive thinking, `medium` effort, the 5-minute cache and automatic caching, showed three properties.

First, the count covered the entire prompt. The system prompt, tokens read from the cache and tokens written to the cache all contributed, and compaction ran on the first request whose total had reached the trigger. Three extra sessions with a 22,000-token system prompt and a 50,000-token trigger confirmed that the system prompt is included. A long system prompt therefore leaves less room for conversation before compaction.

Second, the trigger was not a ceiling on prompt size. The summary was written from the triggering prompt plus 44 tokens. With each user turn adding 10,000 tokens, that combined input ran as much as 7,269 tokens past the trigger.

Third, a compacting request involves two pieces of work, the summary and the reply, and each is priced by the size of its own prompt. This matters on Claude Haiku 5.5 because prompts over 100,000 tokens fall under its long context prices. An overshoot can carry the summary's prompt across that line even when the configured trigger sits below it, so the trigger needs headroom that reflects how many tokens one turn adds.